Every few weeks a platform engineer at a game studio posts in the team chat asking colleagues not to update Claude Code until he has tried the new release with the company's LLM gateway. Some people miss the message.

A version pin replaces that request. A new Claude Code release can alter behavior even when nobody touches the gateway, because some behavior is built into the installed version, and a pin lets the administrator decide when the change lands. He sets `requiredMaximumVersion` to hold developers at a version he has tested. If the studio delivered Claude Code through its own distribution channel, he would use `DISABLE_UPDATES` for the same purpose. Either way, raising the pin comes later, after he has read the release's changelog entry and tested the release against the gateway.